`dataviz` is the built-in skill that the claude-tag-oncall plugin (oncall skills for @Claude Tag in Slack) tells Claude to use for charts. A chart is called for when a trend over time or a comparison across several things carries the point, and it must show something important to the investigation, never decoration. The image is posted with a one-line caption giving window, source and takeaway. Incident timelines mark onset, change and mitigation. Where images can't render, the plugin asks for a compact table.